**Which size limit applies to a large MCP tool result?**

The figure that matters for a large Model Context Protocol (MCP) tool result depends on the Claude product. In claude.ai and Claude Desktop it is about 150,000 characters, beyond which Claude stores the result as a file when its code execution sandbox is active. That number doesn't carry over to Claude Code, which has its own default limit of 25,000 tokens. A developer who needs a different value in Claude Code sets it through `MAX_MCP_OUTPUT_TOKENS`.